**Q: Our team wants every task Claude Code creates to begin with a ticket number like `[TICKET-123]`. Could someone show a working script?**

Use a command hook on the `TaskCreated` event, which runs as a task is being created. Claude Code sends the event's JSON on stdin, and the task's title is in `task_subject`:

```bash
#!/bin/bash
INPUT=$(cat)
TASK_SUBJECT=$(echo "$INPUT" | jq -r '.task_subject')

if [[ ! "$TASK_SUBJECT" =~ ^\[TICKET-[0-9]+\] ]]; then
  echo "Task subject must start with a ticket number, e.g. '[TICKET-123] Add feature'" >&2
  exit 2
fi

exit 0
```

The script captures stdin, pulls out the title with `jq`, and tests it against the pattern. On a mismatch it prints the message to stderr and exits with code 2, so Claude Code deletes the task and returns that text to Claude as the tool's error. A matching title reaches `exit 0`.